A fleet-maintenance app reads mechanics' notes with Claude through a regional Google Cloud endpoint. A test call to the Anthropic-run offering worked, and the developer is tempted to redirect all traffic that afternoon.

One good call leaves four questions open when migrating from Claude Models on Google Cloud (Google managed) to Claude Models on Google Cloud (Anthropic managed):

- **Features:** Look up feature support for every feature the code relies on.
- **Location:** Anyone on a regional or multi-region endpoint today, as this app is, should find out which location the Anthropic managed offering uses.
- **Data retention:** If a workload relies on zero data retention (ZDR), review retention before moving it. ZDR is requested through an Anthropic account representative and might not cover every model.
- **Rate limits:** Check them ahead of moving production traffic, in the Claude Console at `platform.claude.com/spending/rate-limits`.